`allowed_ips` is a list under `gateway.config.upstream` in the Helm `values.yaml` of a Claude Enterprise MCP tunnel. The `upstream` key sits beside `routes`. The list limits the addresses that the tunnel's proxy can reach, and it replaces the default private ranges. As protection against server-side request forgery, fill it with the narrowest IPv4 ranges that cover the servers you route to.

```yaml
gateway:
  config:
    routes:
      search: http://10.0.12.7:9000
    upstream:
      allowed_ips:
        - 10.0.12.7/32
```